**My company runs on Outlook and Teams, not Gmail and Slack. A colleague told me Anthropic's sales plugin includes those too. True?**

Your colleague is right, with one condition. Here is what the sales plugin in Anthropic's knowledge-work-plugins repository includes for these three categories, each shown with its shared placeholder name:

- Email (`~~email`) has Gmail and Microsoft 365 (Outlook).
- Calendar (`~~calendar`) has Google Calendar, Calendly and Microsoft 365 (Outlook).
- Chat (`~~chat`) has Slack and Microsoft 365 (Teams).

The condition is that the Microsoft 365 connector needs setup at the organization level. An admin has to enable it in Claude before people at your company can sign in.